**How far to trust the commit reported for an archive**

Git hosts can record a commit in the comment field of a ZIP download. When such a file is uploaded to `validate_archive` in the Claude Enterprise Plugins API, the report repeats that commit if one is present, without verifying it. An archive has no branch to report either, so the branch field `ref` is `null`, just as it is when `validate_repository` is given a commit SHA or reads the default branch with no branch named. The field carrying the commit, whichever endpoint was used, is `commit_sha`.